**Q: Changing versus archiving a Linked billing app's operator service account: same effect on billing?**

The effects differ, and both matter once customers are linked. The operator service account is the non-human account in your Claude organization that alone can bill the linked customers of a Linked billing app (beta on Claude Platform).

* **Changing it** to another service account stops customers' OAuth tokens from billing.
* **Archiving it** stops all billing as your app, so it is the broader of the two.

After either action, `auth.claude.com` also refuses every refresh of a working token with `unauthorized_client`. If your back end bills with customers' own access tokens, a change alone is enough to interrupt that billing.